**Choosing a style for an action**

A button that deletes mail or archives it in bulk is destructive or risky, so the agent in the Claude Agent SDK email-agent demo should give it the style `danger`. A button that offers an optional step or an alternative gets `secondary`, and a main recommendation gets `primary`. The demo's Actions Specification (v2) lists these three choices in the system prompt guideline "Choose Appropriate Style", and the chosen value goes in the action's `style` field.

```json
"style": "danger"
```